A freelance technical writer spends most of her day in Claude Code and has several documentation jobs running through DocuGen. Before she promises a client a handover, she wants to know two things without leaving her working session: how much credit remains on her account, and where each job stands.

Fibtec DocuGen, a plugin listed in the Claude marketplace, answers those questions. Its listing says it lets a user check their DocuGen credit, along with the status and delivery facts of their documentation sessions, from Claude Code. With the plugin, the writer can look up her remaining credit and then check each documentation session's status and delivery facts in the same place she is already working. The plugin only reads this information, and DocuGen itself is in pilot, with access by request.